**On Google-managed Claude, I thought flipping the Cyber Verification Program on gave every request access immediately. Is there another trigger?**

There is, when you use the program through Enterprise Frontier Safeguards (EFS, in beta). On Claude Models on Google Cloud (Google managed), the project must be opted in to EFS and the Cyber Verification Program must be on for that project. With both in place, requests that EFS covers get program access once encrypted copies of their prompts and responses go to your organization's buckets.

Note the scope: the access applies to requests that EFS covers. Also confirm that the opt-in really happened, since Google's enrollment steps and bucket setup don't perform it.